**Where does a gateway URL go when an `ant` command uses a named profile? I assumed the environment still covers it.**

Put it in the `--base-url` flag or in the profile's `base_url`. When the `ant` CLI for the Claude API runs with `--profile`, which selects a named profile for that command, requests ignore `ANTHROPIC_BASE_URL`.

```bash
ant models list --profile staging --base-url https://gateway.example.com
```

The profile name and URL here are placeholders.

Credentials in custom headers are affected in the same way. With `--profile`, any `Authorization` or `X-Api-Key` line in `ANTHROPIC_CUSTOM_HEADERS`, the variable for extra HTTP headers, is ignored. The exception for both `ANTHROPIC_BASE_URL` and those header lines is a command to which you pipe a key or token.